An office manager at an architecture firm remembers buying Claude as a present for several interns a while ago. One intern says that nothing ever arrived, and the manager is trying to recall how the presents were supposed to reach people.

These were Claude gift subscriptions, and those purchased while they were still available had two delivery options. With email delivery, the recipient received the gift directly in their inbox. With a shareable link, the purchaser received a link and passed it on however they liked. So the manager has two places to check: the intern's inbox if email delivery was chosen, or the link that the manager received if the shareable link was chosen. Buying a fresh gift isn't possible, as gift subscriptions are currently unavailable to purchase.